# Troubleshooting: 400 errors from Claude through the OpenAI SDK

**Symptom:** A Chat Completions request sent with an official OpenAI SDK to the Claude API (`https://api.anthropic.com/v1/`) fails with a 400 error. The OpenAI SDK compatibility layer silently ignores most fields that it doesn't support, but the cases below are rejected outright.

**Sampling fields.** On Claude 4.7 and later models and on Claude Mythos Preview, the request fails if `temperature` is below 1 or if `top_p` is anything other than `0.99`. Remove both fields.

**Forced tool calls.** Some models reject a `tool_choice` that compels a tool call, which means either `"required"` or a named function. Change the value to `"auto"`.

**JSON mode.** The only accepted `response_format` is `json_schema` with `strict: true`. Both `json_object` and `text` produce the error.

**Custom schema keywords.** Except on Claude 5.5 and earlier models, the schema inside `response_format` cannot contain a keyword from outside JSON Schema, for example a custom `x-order`. The keyword `nullable` is an exception that works on strings, numbers, booleans, arrays and enums. It still fails on objects, next to `anyOf`, `allOf` or `$ref`, and inside `allOf`.

**Media parts.** Audio and file inputs aren't available through the layer. Check the messages for a content part of type `input_audio` or `file`, since either one causes the rejection.

One field to rule out is `reasoning_effort`. The layer ignores it, so it is not the cause of the error.